**Q: Newbie question: a Claude Agent SDK subagent has both `description` and `prompt`. Aren't those the same thing? What do the fields each do?**

They do different jobs. A subagent is a separate agent instance that the main agent spawns, and `description` tells Claude when to use it. The `prompt` defines the subagent's behavior and expertise once it is running. Two more fields shape it further: `tools` restricts what the subagent can do, and `model` overrides the default model for that subagent.

Here are all four in the Python SDK:

```python
from claude_agent_sdk import AgentDefinition

reviewer = AgentDefinition(
    description="Expert code review specialist. Use for quality, security, and maintainability reviews.",
    prompt="You are a code review specialist with expertise in security, performance, and best practices.",
    tools=["Read", "Grep", "Glob"],
    model="sonnet",
)
```

The TypeScript SDK uses the same four field names.